What could have been exposed decides what you do, and more than one answer may be true. A possibly exposed **Beta token** calls for rotation by an Owner, which disconnects its tunnel clients, plus contact with the Anthropic account team. Possible exposure of a Tunnels API key, cluster, host or Owner's account starts with revoking the active keys. Other exposures go to the compromise procedure when one of its cases fits, or else to the leaked-token steps. Work through all matching cases on a Claude Enterprise research preview MCP tunnel whose page shows a Beta token or "Use connect tokens for this tunnel".